**Q: I split my plugin's hooks into pre-tool-use.json, post-tool-use.json and stop.json. Claude Code will pull them in if hooks.json points at them with a file reference, right?**

No, Claude Code doesn't support file references in `hooks.json`. The plugin-structure skill (plugin-dev plugin) does describe your split: it is the event-based pattern, with one file per event type and a `hooks.json` that combines them. Its example illustrates the combined file like this:

```json
{
  "PreToolUse": ${file:./pre-tool-use.json},
  "PostToolUse": ${file:./post-tool-use.json},
  "Stop": ${file:./stop.json}
}
```

The skill's note on that example says to use a build script to combine the files, because the `${file:...}` form is not something Claude Code supports. Keep your per-event files, and have a build script merge their contents into `hooks.json`.